**The tool search tool and forced tool use**

The tool search tool is a Claude Platform feature that lets Claude search a developer's tool catalog and load only the tool definitions it needs. Forced tool use is a Messages API feature that makes Claude call a tool instead of answering directly. It can require a tool call in general or a call to one specific tool. The first feature affects which definitions get loaded, and the second affects whether Claude must use a tool.